On the servers of a veterinary records product written in C#, `ANTHROPIC_API_KEY` is set machine-wide for other jobs. This product has its own Claude key and must present it in `X-Api-Key`, the only header its API gateway inspects, without the machine-wide credential tagging along.

Version 13 of the `Anthropic` package (Claude API version `2026-10-21`) sends `ApiKey` as `Authorization: Bearer <key>`, so the key has to be placed in `X-Api-Key` by hand, using `ExtraHeaders`:

```csharp
AnthropicClient client = new(
    new ClientOptions
    {
        ApiKey = null,
        AuthToken = null,
        ExtraHeaders = new Dictionary<string, string> { ["X-Api-Key"] = apiKey },
    }
);
```

The two `null` assignments solve the second half of the problem. With `ApiKey` and `AuthToken` both set to `null`, a credential that the SDK finds in `ANTHROPIC_API_KEY` or `ANTHROPIC_AUTH_TOKEN` is not sent in addition. The Claude API accepts the key in either header.